**HashiCorp Vault as the secret store: can I list several login methods as fallbacks?**

*I planned to configure AppRole and a token file together so the server has a backup.*

You have to pick one. For HashiCorp Vault, the `secret_store` section of a self-hosted Claude Managed Agents server takes exactly one of three login methods: `approle`, `kubernetes` or `token_file`. Alongside it, set `type` to `hashicorp_vault`, give the Vault `address`, and choose a `prefix`, the name prefix under which the server writes vault credential secrets. This example has AppRole active and the two alternatives commented out:

```yaml
secret_store:
  type: hashicorp_vault
  address: https://vault.internal:8200
  prefix: cma-server/prod/
  approle:
    role_id: <role-id>
    secret_id_file: /run/vault/secret-id
  #kubernetes: { role: cma-server }
  #token_file: /run/vault/token
```

To switch methods, remove or comment out the `approle` block and enable one of the others.